If grants from Claude Managed Agents reach a different authorization server than you intended, look at which server your MCP server lists first. Anthropic picks the first entry whenever the protected resource metadata names more than one, and it locates the token endpoint from the metadata that MCP authorization defines. This discovery rule applies to workload authorization grants, the beta agent-identity JWTs that are available by request.